An evaluation harness at a small AI consultancy runs the same prompts across many Claude models and totals the cost of each run. Its maintainer wants an allowlist of model IDs for which his logic about declined requests and retries is known to hold.

Refusals and fallback pricing on Claude Platform covers which declined requests are billed and what a retry on another model adds. Twelve models are listed as supported, shown here as a Python set:

```python
SUPPORTED_MODELS = {
    "claude-haiku-5-5",
    "claude-sonnet-5-5", "claude-sonnet-5-6",
    "claude-opus-5", "claude-opus-5-5", "claude-opus-5-6",
    "claude-fable-5", "claude-fable-5-1", "claude-fable-5-2",
    "claude-mythos-5", "claude-mythos-5-1", "claude-mythos-5-2",
}
```

That is one Haiku model, two Sonnet models, and three each of Opus, Fable and Mythos. The harness prices a billed refusal at the rates of whichever model ran it.